**Study notes: SigV4 on Claude Platform on AWS in four points**

**1. Its place.** Claude Platform on AWS, the Anthropic-operated Claude API accessed through an AWS account, accepts two authentication methods. AWS IAM with Signature Version 4 (SigV4) request signing is the primary one, and API key authentication is the second. Choosing between them changes neither the base URL nor the request format.

**2. Its fit.** SigV4 is the enterprise-native path: it works with the AWS IAM policies, roles and auditing that an organization already runs. For local development and scripts, the simpler integration paths, an API key can stand in for it.

**3. Its credentials.** Signing needs AWS credentials, configured by a method that the SDK supports. The AWS default credential provider chain includes six sources:

- the variables `AWS_ACCESS_KEY_ID`, `AWS_SECRET_ACCESS_KEY` and `AWS_SESSION_TOKEN`
- the shared credentials file, `~/.aws/credentials`
- the shared config file, `~/.aws/config`, with SSO and `credential_process` included
- web identity, set through `AWS_WEB_IDENTITY_TOKEN_FILE` and `AWS_ROLE_ARN`, for IRSA and GitHub Actions
- ECS container credentials
- IMDS, the EC2 instance metadata service

**4. Its check.** One AWS CLI command shows whether the credentials are working:

```bash
aws sts get-caller-identity
```

*Recall exercise.* Match each caller to a source: an engineer who signs in with SSO, a GitHub Actions workflow, an ECS container, and a process on an EC2 instance. The answers are `~/.aws/config`, web identity, ECS container credentials, and IMDS.